# Script Tag and React Compared: One Zoom Video SDK Lifecycle

The session join pattern in the video-sdk skill of the Zoom plugin (partner-built, in the anthropics/knowledge-work-plugins GitHub repository) shows a Zoom Video SDK web session in a CDN version, which loads the SDK through a script tag, and in a React version. Both follow the lifecycle order the example states: `createClient() → init() → join() → getMediaStream()`. They differ in how they obtain the SDK and how they arrange the calls.

| | CDN version | React version |
|---|---|---|
| Obtaining the SDK | `const ZoomVideo = WebVideoSDK.default;` | `import ZoomVideo, { VideoClient, Stream, VideoQuality } from '@zoom/videosdk';` |
| Structure | One async `init()` function | A `VideoSession` component with four `useEffect` hooks |
| Join values | Placeholders `'topic'`, `'JWT'`, `'User'` | Props `topic`, `signature`, `userName` |

The CDN code reads `WebVideoSDK.default` because that is how a script-loaded build such as `zoom-video-sdk.min.js` is exported. After `ZoomVideo.createClient()`, it runs the NPM version's sequence unchanged: `await client.init('en-US', 'Global', { patchJsMedia: true })`, then `await client.join('topic', 'JWT', 'User')`, then `stream = client.getMediaStream()`, followed by the same event setup and media start.

React spreads that work over separate effects, one each for initializing the SDK, joining the session, setting up event listeners and starting the user's own video. The first has an empty dependency array, so it runs on mount. It passes the same arguments to `init()` as the CDN code, keeps the client in state, and adds a teardown call that the CDN snippet does not show:

```typescript
useEffect(() => {
  const init = async () => {
    const zmClient = ZoomVideo.createClient();
    await zmClient.init('en-US', 'Global', { patchJsMedia: true });
    setClient(zmClient);
  };
  init();

  return () => {
    ZoomVideo.destroyClient();
  };
}, []);
```